"Do I have to host these two files myself?" A freelance programmer is adding a Zoom connection test to a client's event site, and the method that starts the test takes two URLs before anything else. She has no files of her own to point them at.

She can leave both empty. In the Zoom Probe SDK (`@zoom/probesdk`), the `jsUrl` and `wasmUrl` arguments of `prober.startToDiagnose` are optional. The first points to a custom hosted prober.js, and the second points to a custom hosted prober.wasm loader. The Comprehensive Network Diagnostic Pattern, an example in the Zoom plugin in Anthropic's knowledge-work-plugins repository, passes an empty string for each:

```javascript
const jsUrl = "";   // optional custom hosted prober.js
const wasmUrl = ""; // optional custom hosted prober.wasm loader
```

The empty strings still fill the first two positions in the call, ahead of the config object and the stats callback.